`fill_pdf_form_with_annotations.py` is the script that the pdf skill in Anthropic's anthropics/skills repository uses to fill a PDF form lacking fillable fields. It takes the input PDF, the fields.json file describing each entry, and the output path:

```
python scripts/fill_pdf_form_with_annotations.py <input.pdf> fields.json <output.pdf>
```

According to the skill's FORMS.md guide, where this is Step 3, the script auto-detects the coordinate system used in fields.json and handles the conversion itself.